**Switching an agent's model and carrying its dependents along**

Suppose the `model` line in `agents/summarizer.md` needs to change, and a deployment points at that Claude Managed Agents agent. Edit the line, save the file and sync once. The agent receives a new version, and the resources that reference it are updated as part of the same run, with no second pass required. The command that does this is `ant apply` in the Anthropic CLI, which needs `ant` 2.18.0 or later.